**How to move an Owner to a custom role with Owner access (beta) on Claude Enterprise**

Owners on a Claude Enterprise plan take their permissions from the Owner role and skip custom roles. Owner access, a custom role permission in beta, gives a role all the admin permissions of an Owner. The user then has full admin access, while the custom roles assigned to their groups still govern their capabilities, connectors, and models. The permission matches the Owner role, not the Primary Owner role.

You can turn it on if you are an Owner, a Primary Owner, or a member whose custom role has Identity & Access set to "Can manage."

**Turn on the permission**

1. Go to Organization settings > Roles.
2. Open the role you want to edit, or click "Add role" to create one.
3. On the Permissions tab, turn on Owner access.
4. Click "Save role."

**Move the user, in this order**

1. Add the Owner to a group that is assigned to the role.
2. Change the person's role to "Custom."

Both conditions are required: Owner access reaches only users whose role is "Custom" and who belong to a group assigned to the role. The group comes first because switching an Owner to "Custom" removes their built-in Owner access.

**If roles come from directory sync**

In organizations where roles come from directory sync with group mappings, the mapping decides the member's role. Map the user's identity provider group to "Custom" rather than Owner.